**Prompt review: asking Claude Cowork for a post-earnings model check**

An analyst submitted this draft prompt for Claude Cowork, with the model folder attached and the S&P Global connector enabled:

```
ACME reported. Update my model.
```

**Comment 1: spell out the steps.** A good prompt for this job lists four. Claude should pull the earnings release and call transcript from S&P, read the model in the folder and flag where the forecast was off, identify the assumptions that the transcript doesn't support, and deliver a brief for Excel with cell references, what to change and why. The draft names none of them.

**Comment 2: keep the decision with the analyst.** "Update my model" hands over a judgment that belongs to you. In this workflow Claude retrieves the data and cross-references it, and you choose what changes after reviewing what Claude has flagged. Close the prompt with this line:

```
Show me the flags before I touch anything.
```

**Comment 3: use follow-ups for detail.** Narrower questions can come after the first reply. In Cowork, you can ask "how does the actual number compare to what I had in my model?" You can also ask Claude whether one assumption, such as a gross margin several years out, is too aggressive given what management actually said on the call.

**Comment 4: plan for next quarter.** The post-earnings update repeats as the same loop every quarter. Once this Cowork conversation works, save it as a skill, so that the next earnings report starts one click in.